**Trusted issuer registration**

Trusted issuer registration is how a customer's administrator tells a connector's product whose identity assertions to accept under Enterprise Managed Auth, available on Claude Team and Enterprise plans. An identity assertion is the signed JWT that Claude exchanges for an access token. The administrator can register issuers in two places: the admin settings of the connector's product, or Claude itself through express admin setup. Express admin setup is the recommended route.